**`preferredDisplayMode` where the side panel uses tabs**

`preferredDisplayMode`, set to `fullscreen` on a `ui://` resource, asks Claude to put an MCP App view (a rendered instance of the app's UI) in the side panel without a click. Where that panel shows views as tabs, Claude counts closing the last tab of your connector's views as the user closing your view. Views from your connector then stay in that conversation, on the web and in Claude Desktop, until the user reloads the page or opens one of them with the expand button above an inline view.